**I'm writing unit tests for our Claude Platform OAuth callback route. Which bad inputs should make it bail out?**

After an approval in Claude Platform OAuth (beta), `auth.claude.com` redirects the browser to your `redirect_uri` with three query parameters: `code`, `state` and `iss`. The required checks give you three failure cases:

- `state` differs from the value you sent in the authorization request.
- `iss` is missing.
- `iss` is anything other than `https://identity.anthropic.com/users`.

Include a fixture where `iss` is `https://auth.claude.com` and expect a rejection, because the issuer value deliberately has to match a host that differs from the endpoints' host. For the happy path, assert that the handler exchanges `code`, the authorization code, at the token endpoint, `https://auth.claude.com/v1/oauth/token`.